The remote MCP server URL is the address that Claude asks for when a user adds a Custom Connector, the feature linking Claude to an internet-hosted Model Context Protocol (MCP) server. This URL should be provided by the server's developer or administrator. Enter it in complete form, with the https:// protocol at the start and any necessary path components included, as in this example:

```text
https://example-server.modelcontextprotocol.io/mcp
```